Styling code can either hardcode its values or draw on the real theme values that an organization has defined. To support the second option, Claude can be given the organization's design tokens, meaning its colors, typography, spacing, radius and shadows. These tokens are one of the kinds of information supplied by Tseha (Tseha.io), a product available through the Claude marketplace.